A junior accountant inherits a folder of workbooks and cannot tell which report each one is. He worries that an automated review will analyze a file as the wrong kind of report.

The tres-report-analyzer skill in the TRES Finance plugin for Claude Code makes identification its first step. It tells Claude to use the tab names as the primary signal for which TRES report an XLSX file is. For example, tabs named `Overview` and `raw_data`, with a Safety Check column, indicate Asset Roll Forward. Column headers help where tabs alone are shared between reports.

When the report type cannot be identified, the skill instructs Claude to tell the user so and ask them to confirm which report it is. If one of the accountant's files matches no known layout, he gets that question and supplies the report name himself.